**How do I keep Claude Code terminals out of the Enterprise Admin Console's OpenTelemetry export?**

When **OTLP endpoint** is filled in on the console's **Telemetry & updates** page, terminals signed in to your organization send OpenTelemetry data to your collector. To exclude them, go to **Organization settings > Products > Claude Code**, add this `env` entry to the JSON on that page, and click **Save changes**:

```json
{
  "env": {"CLAUDE_CODE_ENABLE_TELEMETRY": "0"}
}
```

Check one side effect before you save. The same entry also stops export to a collector that the computer's managed settings name, meaning the Claude Code settings that you deploy to the computer, such as a `managed-settings.json` file. That collector does not take over the data.